**Is there something I must switch on so declined requests get a second chance?**

*A colleague told me Claude Fable 5.2 hands declined prompts to a backup model automatically. Mine just end.*

Your colleague left out a step. Refusal fallbacks on `claude-fable-5-2` are opt-in per request, and a declined request without them simply stops. Two additions to the Messages API call turn on this beta feature:

```
anthropic-beta: server-side-fallback-2026-07-01
```

```json
"fallbacks": [{"model": "claude-opus-4-8"}]
```

Including both by default is the recommended practice. After a policy decline, the API re-runs the same request on the fallback model inside the same call. Check your deployment first: the Batches API rejects `fallbacks`, and the parameter is unavailable on Amazon Bedrock, Vertex AI and Microsoft Foundry.